An agent told Anneke's support team that their customer count had jumped and that the service was healthy during a database outage. Both statements followed from sensible guesses, and both were wrong for her environment.

Such traps go in the gotchas section of an Agent Skill, the list in `SKILL.md` of environment-specific facts that defy reasonable assumptions. Entries look like this:

```markdown
## Gotchas

- The `users` table uses soft deletes. Queries must include
  `WHERE deleted_at IS NULL` or results will include deactivated accounts.
- The user ID is `user_id` in the database, `uid` in the auth service,
  and `accountId` in the billing API. All three refer to the same value.
- The `/health` endpoint returns 200 as long as the web server is running,
  even if the database connection is down. Use `/ready` to check full
  service health.
```